**What should a healthy cache hit look like in Claude's usage numbers?**

It shows up as a large `cache_read_input_tokens` value. Two fields in the Claude API response tell you how well a prompt caching strategy performs: `cache_read_input_tokens` is the number of tokens retrieved from the cache, and `cache_creation_input_tokens` is the number of new tokens written to it.

Take a 200k-token document that is already cached, followed by a 50-token user question:

- `cache_read_input_tokens`: 200,000
- `cache_creation_input_tokens`: 0
- `input_tokens`: 50 (the uncached tokens after the last `cache_control` breakpoint)

Those sum to 200,050 input tokens. The whole document came from the cache and nothing new had to be written. In the Python SDK, `print(response.usage.model_dump_json())` on a Messages API response displays the usage fields.